When a Zoom token request or API call fails, the two examples in the partner-built Zoom plugin's authentication-flows guide report it differently. Python delegates to the `requests` library, making the same call after the token request and after each API request:

```python
response.raise_for_status()
```

Node.js composes its own messages. A token failure reports the `error` and `reason` fields that came back, and an API failure reports the HTTP status together with the error body. Both implementations are versions of the guide's `ZoomS2SAuth` token manager class.